**A model router that loses reasoning mid-conversation**

An application that routes turns among Claude models may find that reasoning from Claude Sonnet 5.6 doesn't reach the next model. Unless that next model is Claude Opus 5.6, the Claude API removes that reasoning from the request. Routing built for Claude Sonnet 5.5 might not expect this, because several other models accept what Claude Sonnet 5.5 produces. The router should still pass the whole history on every turn, so the earlier reasoning is readable if traffic switches back to Claude Sonnet 5.6. The content in question is the model's thinking blocks.